Transcripts that stay in storage until they are deleted are part of how sessions work in Anthropic's beta agent service, because each session is a stateful resource. That service, Claude Managed Agents, falls outside zero data retention (ZDR). Only self-hosted Managed Agents under Legacy ZDR is exempt from this exclusion, so any other deployment should be treated as not ZDR-eligible.